# Tool Configuration Types in Managed Agents, Compared

The beta Managed Agents API in Anthropic's Claude API reference names its agent tool configuration types in pairs, one with a `Params` suffix and one without. One pair covers the defaults for a whole toolset (a group of tools), and the other covers a single tool.

| Type | What it represents |
|---|---|
| `BetaManagedAgentsAgentToolsetDefaultConfigParams` | Default configuration for all tools in a toolset |
| `BetaManagedAgentsAgentToolsetDefaultConfig` | Resolved default configuration for agent tools |
| `BetaManagedAgentsAgentToolConfigParams` | Configuration override for a specific tool within a toolset |
| `BetaManagedAgentsAgentToolConfig` | Configuration for a specific agent tool |

**The toolset pair.** Both types have fields named `enabled` and `permission_policy`, but they differ in what is required. In the `Params` type the two fields are optional. `enabled` states whether tools are enabled and available to Claude by default, and it is treated as true when left unspecified. The resolved type lists `enabled` as a boolean and `permission_policy` as the policy for tool execution, with neither one marked optional.

**The policy field.** A default `permission_policy` controls whether calls to tools are auto-approved or need confirmation. In both toolset types it is a `BetaManagedAgentsAlwaysAllowPolicy`, a `BetaManagedAgentsAlwaysAskPolicy` or a `BetaManagedAgentsAutoPolicy`.

**The single-tool pair.** These two are not single objects but unions of eight per-tool types each. The `Params` union includes `BetaManagedAgentsBashToolConfigParams`, `BetaManagedAgentsEditToolConfigParams` and `BetaManagedAgentsReadToolConfigParams`. The other includes `BetaManagedAgentsBashToolConfig`, `BetaManagedAgentsEditToolConfig` and `BetaManagedAgentsReadToolConfig`. Five more types complete each union.